A Python worker serving a self-hosted Claude Managed Agents environment has cleanup to finish at shutdown: halting the work item in flight and uploading memory files that changed. It gets the chance to do this when its asyncio task is cancelled, so avoid killing the process. Register handlers on the running loop and await the task while suppressing the cancellation error:

```python
task = asyncio.create_task(worker.run())
loop = asyncio.get_running_loop()
for signum in (signal.SIGINT, signal.SIGTERM):
    loop.add_signal_handler(signum, task.cancel)
with contextlib.suppress(asyncio.CancelledError):
    await task
```

Here `worker` is an `EnvironmentWorker`, and the handler for both signals is `task.cancel`.